An event shares one Minecraft world seed, so `MC_SEED` must be set. The join panel and share block use the server's public base URL, which the recommended `PUBLIC_URL` supplies. A host can also name the event on the projector's cast view with `EVENT_NAME`, change the listen port from 8888 with `PORT`, move the board snapshot from `./data` with `DATA_DIR` (a volume should be mounted there), and fill the join panel and QR code with `REPO_URL` / `REPO_DIR`; those are all optional. These variables configure the Agent Battle event server in anthropics/cwc-workshops.